**Q: Over 100 merged PRs a day from one agent. So most Delivery Hero engineers must be on Herogen already?**

No. When the Claude case study on Delivery Hero was written, only about 15% of the company's engineers were using Herogen, its autonomous software delivery agent. Even at that level of adoption, Delivery Hero reported more than 100 merged pull requests per day from the agent. A pull request, or PR, is a proposed code change for review, and Herogen's output made up about 9% of all the company's PRs. Rodrigue Schäfer, Vice President of Platform, noted that this daily volume is what a typical engineer produces in an entire year.